Only the agent that started a run can supply the plan behind it, and it does so inside the same session, as a billed turn. In Claude Managed Agents (beta) that plan is the dynamic workflow. Wait until the work has finished, confirm that the session's owner accepts the charge, and then send a `user.message`. In the TypeScript SDK:

```typescript
await client.beta.sessions.events.send(session.id, {
  events: [{ type: "user.message", content: [{ type: "text", text:
    "Print the workflow that you started the run with, word for word, in one code block. Do not start another run." }] }],
});
```

This is a one-off diagnostic step and stays out of application code unless the owner wants it there.